**Dreams: five routes, five permissions**

Dreams is a research preview feature, and access to it must be requested. On Claude Models on Google Cloud (Anthropic managed), each Dreams route has its own IAM permission:

```
POST /v1/dreams                     dreams.create
GET  /v1/dreams/{dream_id}          dreams.get
GET  /v1/dreams                     dreams.list
POST /v1/dreams/{dream_id}/archive  dreams.archive
POST /v1/dreams/{dream_id}/cancel   dreams.cancel
```

Among the predefined roles, the three `POST` routes need `roles/claude.user` or `roles/claude.admin`, and the two `GET` routes are also open to `roles/claude.viewer`.